# Three levels of bookkeeping for streamed agent text

How much state a client keeps for event deltas in Claude Managed Agents (beta, header `managed-agents-2026-04-01`) depends on what it displays and on its SDK language. Event deltas deliver fragments of an `agent.message` during generation, and the complete buffered message arrives once the model request finishes.

**No state at all.** A terminal tool can write fragments straight out and then print the record. This Python loop, reading a session thread stream opened with `event_deltas=["agent.message"]`, uses no helper:

```python
for event in stream:
    match event.type:
        case "event_delta":
            print(event.delta.content.text, end="")
        case "agent.message":
            print()
            for block in event.content:
                if block.type == "text":
                    print(block.text, end="")
        case "session.thread_status_idle":
            break
```

The `agent.message` branch matters because previews are best effort and only the buffered event is authoritative.

**A helper plus a map.** A client that redraws the running text needs to know which event and which content block a fragment extends. The accumulator helpers in the Python, TypeScript and PHP SDKs take care of the block `index`. Matching by event `id` falls to the developer, who keeps one entry per ID and folds each delta into it:

```python
previews: dict[str, BetaManagedAgentsAgentMessageEvent] = {}

preview = accumulate_managed_agents_event(previews.get(event.event_id), event)
if preview is not None:
    previews[event.event_id] = preview
```

**A helper alone.** In Go, Java, Ruby and C#, the helper covers both dimensions: it tracks the index and also keys the growing preview by the event's ID. Go and C# capitalize these names as `Index` and `ID`.

At the second and third levels, one accumulator instance serves one stream connection.